**Worked example: a second MCP tunnel stack on Docker Compose, pulled from a team registry**

An operator runs the Claude Enterprise MCP tunnel stack on a Linux host with Docker Compose, in an install named `mcp-tunnel`. She needs a second install, and she wants its images to come from her team's own registry.

She settles the name first. Calling the new install `mcp-tunnel` again could overwrite the live stack, so she leaves the original as it is and chooses `mcp-tunnel-3`. On Compose the name belongs to the directory where `docker-compose.yaml` lives, because that directory gives the Compose project its name. She creates a directory called `mcp-tunnel-3`. From then on, whenever an instruction mentions `mcp-tunnel` and she is working on the new install, she types `mcp-tunnel-3`. That habit continues past setup into later commands. Had she been using Argo CD, the name would have gone on the Application and its namespace.

The images come next. She verifies the release while it is still at the public addresses, and copies it only afterward. For the copy she uses `crane copy` and refers to the release by digest, since the tool must keep the digest intact.

With the copies in place, she opens `.env` for the new deployment and points `PROXY_IMAGE` and `TUNNEL_CLIENT_IMAGE` at them. Those two settings are how a Compose deployment selects images from a private registry.

Her runbook for the new install gains one standing entry: copy the new images to the team registry before every upgrade.